Archive first, delete second: this order protects memory store changes in self-hosted Claude Managed Agents. Archiving a session gives its sandbox, the environment where the agent works, time to save changes that the agent made to memory stores. Deleting the session outright skips that opportunity, and every memory store change that the sandbox has not yet saved is lost.